Gating agent sessions inside a sandbox with Ory auth is the goal of one skill in Ory's Claude Code plugin. Sessions of Claude, Codex, Gemini, OpenClaw and OpenCode are all covered when they run within the sandbox, because the E2B (e2b.dev) template starts up with `@ory/claude-code` already installed. The skill that scaffolds this template is ory-e2b-sandbox, part of the Ory Agent Plugin.